**Q: My generator yields the instructions first and the data second, and I pass it to `client.query()` on a `ClaudeSDKClient`. I assumed the Python Agent SDK collects all of it before Claude answers. Does it?**

It doesn't. When `ClaudeSDKClient.query()` receives an async iterable, Claude Code starts responding to the first yielded message the moment it arrives, without waiting for the iterable to finish. `receive_response()` then stops at the `ResultMessage` that ends that response.

Two rules follow. Combine everything Claude should read before answering into one message, and give each `query()` call its own `receive_response()` loop. For your case, merge the instructions and the data:

```python
async def message_stream():
    instructions = "Analyze the following sensor data"
    data = "Temperature: 25°C, Humidity: 60%"
    yield {
        "type": "user",
        "message": {"role": "user", "content": f"{instructions}: {data}"},
    }
```

Send it with `await client.query(message_stream())`.